Imagine an agent that talks to a project tracker through an MCP server in Claude Managed Agents, and the tracker's credential has to be replaced. The agent holds the declaration of the server, but the credential arrives from somewhere else, being injected at the session. That source of credentials is a vault, and rotation is one of its operations. The rest of the list is create, credential add, OAuth refresh and archive.